**`/cost` and the `prompt_cache` status line field: cache-miss causes**

`/cost` and the status line's `prompt_cache` field both gained new information in Claude Code 2.1.260 (September 3, 2026): a likely cause for prompt-cache misses. Examples of such causes included changed tool definitions, a changed system prompt, and a session that sat idle past the TTL (the cache's time to live). The reported reason was a likely cause, not a confirmed one.